**Q: `aws sso login` fails when I open Claude Desktop from Finder on my Mac. Third-party deployment. Fix?**

Have your administrator set `inferenceBedrockAwsCliPath`. Claude Desktop v1.13576.0, released 2026-06-16, added this managed configuration key for third-party (3P) deployments, and it holds the absolute path of the AWS CLI.

The key was added to fix this failure: `aws sso login` did not work when the app was launched from Finder on macOS and the AWS CLI was not on the default search path. Giving the app the CLI's full location means that it no longer has to find the program on that search path. The value must be an absolute path, so find where the AWS CLI is installed on the Mac and enter that full location.